In a PHP admin panel for a survey reporting product, a badge appears when a Claude code execution tool lists the direct caller among its allowed callers. After the move to v1 of the Claude PHP SDK, for API version `2026-10-21`, the badge vanishes and the logs show no exception.

The check compares a property the developer set with an enum case, a named member such as `AllowedCaller::DIRECT`. Version 1 stores the case's value in place of the case, so that comparison comes out false and nothing is thrown. Comparing against `->value` brings the badge back:

```php
$tool = CodeExecutionTool20250825::with(allowedCallers: [AllowedCaller::DIRECT]);

// Before
in_array(AllowedCaller::DIRECT, $tool->allowedCallers, true);

// After
in_array(AllowedCaller::DIRECT->value, $tool->allowedCallers, true);
```

Since no error marks these spots, the developer has to search the code for them.